A paused session doesn't always wait on your code. On a self-hosted Claude Managed Agents server, workers run tools such as `bash`, usually without interrupting the turn. A call left untaken by any worker for about 3 minutes pauses the session, and the thing that ends this pause is a worker returning the result. The client's whole job is to keep its stream open until the turn resumes. The stop reason reported is `requires_action`, the same value used for custom tool calls and confirmation requests.